Suppose a company wants its Claude spending to appear alongside the rest of its cloud costs and wants access governed by its provider's identity and access management (IAM). That need points to the cloud platform APIs, which provide Claude through AWS, Google Cloud, or Microsoft Azure. Existing cloud commitments and specific compliance requirements are the other reasons to take this route. The tradeoff is that features and their timing differ from one platform to another.